**Finding Slack's own ID for a Claude Tag workspace in Terraform**

To match a Claude Tag workspace record with the workspace as Slack knows it, you need Slack's identifier: a string beginning with `T`, such as `T0123ABCD`. The Anthropic Terraform provider, currently in public beta, reports that value through the data source `anthropic_beta_claude_tag_slack_workspaces`. Each returned item carries a read-only `slack` attribute, and the String `workspace_id` nested inside it is where the `T` identifier appears.

```
items.slack.workspace_id   (String, read-only, e.g. T0123ABCD)
```